**Q: Where do the documents I hand over during ai-governance-legal onboarding end up being used?**

The cold-start interview in Anthropic's ai-governance-legal plugin calls them seed documents, and three of them are tied directly to other skills. Your AI policy feeds drift detection in `/policy-monitor`, which looks for places where your practice has moved ahead of the written policy. A prior impact assessment becomes the template for `/aia-generation`, the skill for AI impact assessments. The vendor agreements become the starting playbook for `/vendor-ai-review`. Claude explains these links when it asks for the documents in Part 5 of the interview.